A library consortium's cataloging agent uses one tool host with services on ports 9001 and 9002. Wanting to be thorough, the developer lists the plain hostname and also the hostname with each port. After the edit, the server won't start.

On a self-hosted Claude Managed Agents server, `mcp.allowed_hostnames` (environment variable `CMA_MCP__ALLOWED_HOSTNAMES`) holds the exact hostnames of the MCP servers, the agent's tool servers, that it can connect to. A host can appear in one of two forms, and listing it both ways stops the server from starting:

- Alone, as in `tools.example.com`, which allows every port.
- As one `host:port` entry for each port, as in `tools.example.com:9001` and `tools.example.com:9002`.

The developer keeps one form and deletes the other. Removing the whole setting is no solution, because without it the server connects to no MCP servers.